# `ProspectorCompany` and `Organization` compared

The Common Room plugin is a partner-built plugin in the GitHub repository anthropics/knowledge-work-plugins, and it connects Claude to Common Room's MCP server. Its prospect skill includes a Common Room Prospector usage guide that separates two object types. A `ProspectorCompany` is a net-new company, and an `Organization` is an account already in Common Room. The guide labels the distinction critical and says never to conflate the two, because their fields and filter sets differ.

| Point of comparison | `ProspectorCompany` | `Organization` |
|---|---|---|
| Where records come from | Common Room's external data graph | The Common Room workspace, with a full profile plus signal history |
| Fields | Company name, domain, size, industry, capital raised, revenue, location | Everything: signals, scores, CRM data, RoomieAI, community activity |
| Filters | Firmographic and technographic only | All firmographic filters, plus signal-based, score-based, segment-based and CRM filters |
| Recommended use | Territory planning, top-of-funnel list building | Prioritizing warm accounts, expansion candidates, intent signals |

Firmographic filters concern company attributes such as size or industry, and technographic filters concern the technology a company uses. RoomieAI is one of the research sources that the plugin draws on.

The rows of the table fit together. A net-new record has seven listed fields and two kinds of filter, and the guide assigns it to early work such as planning a territory or building a first list. A workspace record adds signal history, scores and CRM data, along with filters for them, and the guide assigns it to deciding which existing accounts deserve attention. A filter on signals, scores, segments or CRM data is available only for `Organization` records.